An operations engineer at an architecture firm is building a to-do list of security items that still need a person's sign-off. His list includes items that nobody is able to sign.

He reads from the Claude Compliance API at `GET /v1/compliance/organizations/{organization_id}/security_posture`. There, a manual control's `status` reflects its attestation, the sign-off a person records. `attested_completed` means a Completed (`completed`) attestation is in effect, and `attested_accepted_risk` means an Accepted risk (`accepted_risk`) one is. Both have the `rating` `passed`.

Two other statuses share the rating `not_attested`. The status `not_attested` means no attestation is in effect. The status `attestation_not_enabled` means nobody can attest to the control, and the Security posture page displays it as Descriptive. Filtering on rating mixes these two, so the Python filter should use status:

```python
todo = [c for c in posture["controls"] if c["status"] == "not_attested"]
```